`stop_reason: "pause_turn"` is the value that the Claude API returns when the server-side tool loop reaches its iteration limit. That loop is the one Anthropic runs internally for server-executed tools such as `web_search` and `code_execution`. If the model is still iterating at the moment it hits the cap, the response carries `"pause_turn"` in place of `"end_turn"`. The value tells the application that the work is not complete.